Nothing turns on by default, and some types aren't available, for an organization that is HIPAA-enabled, uses customer-managed encryption keys (CMEK), or has organization-wide zero data retention (ZDR). Organizations with K-12 terms or a hybrid deployment can't get Claude Whiteboards. Outside those exceptions, January 6, 2027 is when Claude Sheets, Claude Whiteboards, and Claude Motion will become on by default, though admins may enable them earlier or leave them off. Anthropic lists four products as already on by default: Claude Data, Claude Docs, Claude Slides, and Claude Design.